**Four tool steps for agent code on Claude Sonnet 5.6**

Four tool-related checklist steps apply to agent code moving to Claude Sonnet 5.6, regardless of the starting model:

1. Move to the computer use toolset if the agent uses an earlier version of the computer use tool.
2. Rename any MCP server that the API rejects.
3. Use `tool_removal` blocks if the agent removes tools mid-conversation.
4. Test agents that clear tool results.

Each one depends on what the agent does with its tools, so an agent takes only the steps that match its behavior.